Scheduling and inventory for Doctors Without Borders staff in the Amazon jungle run on software that the staff made themselves and keep adjusting during use. In Portugal, the need to respond quickly to multiple weather emergencies led a team to stand up a coordination platform. Both cases were reported by Anthropic as examples of what people build with Lovable, which turns plain-language descriptions into working apps.